Compaction with preserved thinking, which lets thinking blocks stay valid in turns kept after an API-written conversation summary, is in beta on the Claude API, Amazon Bedrock, Claude Platform on AWS, Claude Models on Google Cloud (Google managed), and Microsoft Foundry. Both Foundry options are covered: hosted on Anthropic and hosted on Azure. The set of supported Claude models isn't the same across these platforms.